The OAuth 2.0 Dynamic Client Registration Protocol (RFC7591) allows Model Context Protocol (MCP) clients to obtain OAuth client IDs without user interaction. Support is optional: MCP clients and authorization servers MAY implement it. The option is included for backwards compatibility with earlier versions of the MCP authorization spec, and it is deprecated as of MCP protocol version `2026-07-28`, with Client ID Metadata Documents recommended for new implementations.